**Q: How do I limit a tool argument to a few allowed strings? I was hoping Python's short `{"name": type}` schema could handle it.**

It can't. In the Claude Agent SDK, the simple dict schema for Python custom tools, such as `{"latitude": float}`, has no support for enums, meaning parameters restricted to a fixed set of values. You need to pass `@tool` a full JSON Schema dict and add an `"enum"` constraint to the property:

```python
"unit_type": {
    "type": "string",
    "enum": ["length", "temperature", "weight"],
    "description": "Category of unit",
},
```

TypeScript tools declare their inputs with Zod, where `z.enum()` does the job inside the schema passed to `tool()`:

```typescript
unit_type: z.enum(["length", "temperature", "weight"]).describe("Category of unit"),
```

Both versions restrict `unit_type` to the same three values.